**I finally got the cost analysis in Claude Cowork working the way we like. How do I save it so I'm not starting over?**

Turn it into a skill of your own, a saved version of the task that runs with your standards from then on. Start by telling Claude Cowork your rules for the analysis, such as your tag scheme and the spikes you've already accepted. After that, send:

```
Make what we've done in this task so far into a skill called /cost-anomalies.
```

Look over the skill Claude produces, and save it yourself if Claude hasn't already done so. Setting it up takes a few minutes of conversation.